**We'd like to flip a conversation between budget mode and adaptive mode on Claude Sonnet 4.6 to compare them. Caching only looks at the messages, so toggling is free, isn't it?**

It isn't. The thinking settings are part of the cached prompt, so changing them makes the next request miss the prompt cache even when the messages are identical.

That holds in both directions, on Claude Sonnet 4.6 and on Claude Opus 4.6. Going from extended thinking (`"enabled"` with `budget_tokens`) to `"adaptive"` causes a miss, and restoring the budget causes another. When you return to the budget, do it between turns. Extended thinking is deprecated on these two models, and Claude 4.7 and later models reject it.